**MCP version `2026-07-28`**

`2026-07-28` is the current version of the Model Context Protocol (MCP). In MCP's terminology, a revision marked Current is ready for use and may continue to receive backwards compatible changes, which do not alter the version string. Like all MCP version identifiers, it follows the format `YYYY-MM-DD`, where the date shows when backwards incompatible changes were last made.